In Claude Enterprise, "your own certificates" names an MCP tunnel configuration in which the certificate authority (CA) is one that you create. The server certificate used by the tunnel stack's proxy is a separate decision: you can issue it yourself, or you can leave it to the stack's setup component. The term therefore covers two options, called "your own CA" and "your own server certificate." Creating the CA is common to both, and only the second has you produce the proxy's certificate too.